If Google runs the service, and the endpoints, request format and feature set are that service's own, the developer is using Claude on Vertex AI through the `AnthropicVertex` client. Its current name is "Claude Models on Google Cloud (Google managed)", part of Google Cloud's Agent Platform. The similarly named offering that Anthropic operates, Claude Models on Google Cloud (Anthropic managed), should not be confused with it.